When a shared app built in Claude grows from 10 users to 10,000, its creator still pays nothing, since every user draws on their own plan limits. No API key has to be supplied either. The same holds for colleagues on Team and Enterprise plans, who can use a shared app within the organization at no added cost to the person who made it. This is how costs work for artifacts that use Claude, the artifacts that call Claude directly.